Chaining several API calls, covering edge cases once dismissed as impossible, and letting AI process payments or book appointments without a person verifying each step all became possible for Vambe after it tried Sonnet 3.5. The Chilean startup's whole product vision rested on function calling, meaning agents that take actions. Recalling that launch, co-founder Diego Chahuán said trying the model "felt like discovering fire." By the time of the Claude Platform case study, Claude Code and Claude Opus 4.5 were what Vambe's developers were using.